**`skillOverrides` and `claude plugin eval` in a baseline comparison**

`skillOverrides` and `claude plugin eval` are the two ways to get the skill-off run of a baseline comparison in Claude Code, the test that runs prompts with and without a skill. For a personal or project skill, set it to `"off"` in the `skillOverrides` setting:

```json
{
  "skillOverrides": {
    "deploy": "off"
  }
}
```

For a skill that a plugin provides, use `claude plugin eval`, which repeats each run with no plugin loaded.